An office manager's brother has started cleaning houses and is unhappy with his hours. Her first instinct is to tell him to go to personnel or ask a colleague what is normal, and then she realizes he has neither. Anthropic's case study on the National Domestic Workers Alliance describes this as the usual condition: a domestic worker is usually the only worker in their workplace, with no HR department, no manager to escalate to, and no coworkers to compare notes with. The case study adds history. For decades, domestic work sat outside many basic labor protections, like minimum wage and social security. Some of this has changed, but enforcing those protections, or negotiating anything beyond the legal minimum, still falls to each individual worker.